Signing in from the Claude for Microsoft 365 add-in depends on a saved Connection page under Desktop 3P, on the "Allow sign-in from the Claude add-in" switch under Office Agents being on, and on the person still being a member of the organization. An admin reviews these three items in the Enterprise Admin Console when add-in sign-in isn't usable in the organization a member picked. The add-in reports that state with the message "Claude isn't available for your organization here".